Marta runs an online garden-supply shop. Shoppers type things like "something to keep slugs off lettuce," and her exact-word search box returns nothing. She wants results that match what people mean.

The Claude Cookbook recipe "Retrieval-augmented generation using Pinecone" (published February 18, 2024, in Python, written for the older claude-2.1 model) shows this kind of lookup. Product descriptions are first turned into embeddings, which are numeric vectors representing text, with Voyage AI's voyage-2 model and uploaded to a Pinecone index. Once the index is populated, a natural language question is embedded too, and that vector is used to search:

```python
import voyageai
vo = voyageai.Client(api_key=VOYAGE_API_KEY)

question_embed = vo.embed([USER_QUESTION], model="voyage-2", input_type="query")
results = index.query(vector=question_embed.embeddings, top_k=5, include_metadata=True)
```

Pinecone returns semantically similar product descriptions. The recipe demonstrates this on more than 10k Amazon product descriptions, and Marta can apply the same steps to her catalog.